Hourly asset prices for one 24-hour period come from the TRES Finance Asset Fiat Values report; a user who needs multi-day pricing has to generate multiple exports. The tres-report-advisor skill of the TRES Finance plugin for Claude Code lists it among Reference Reports as `DAILY_ASSET_PRICING`. The 9 columns on its single raw_data tab identify the asset (Asset Class, Asset Name, Asset Symbol, Asset Address, Platform) and describe the price (Price, Currency, Price Source, Datetime).